**What can I still send once the budget cap is reached?**

*Claude Managed Agents session, idle with `budget_reached`. Which event types go through?*

Four, known as settle events:

- `user.tool_confirmation`
- `user.tool_result`
- `user.custom_tool_result`
- `user.interrupt`

Every event that would start new work is refused while the session sits at its cap. That includes `user.message`, which is normally queued server-side but here returns a 400 error. The error names the list of accepted events, so the response itself tells you what is allowed.

Being accepted is different from restarting the work. None of these four resumes a session paused at its cap, and an interrupt sent while all threads are paused there is ignored. To continue, raise the session's budget above the consumed list cost or remove it.